"How much have I spent this week?" Oyelaran, a backend developer at a furniture retailer, reaches Claude through his company's Claude apps gateway and has no spend limit assigned. He wants the figure before a planning meeting.

Claude Code 2.1.319 added spend figures to the `/usage` command for developers in his position. In a Claude Code session he types:

```
/usage
```

It shows spend for today, this week and this month. The addition is for developers behind a Claude apps gateway who have no spend limit, and it requires the gateway itself to run version 2.1.319 or later. Updating Claude Code on his own laptop is not enough if the gateway is older, so when the numbers don't appear, the gateway's version is the thing to ask its operator about.